**In Rust I've been reaching for `error_result()` whenever a tool result isn't a success. Can I chain an async-tool status onto it?**

No. In the Claude Rust SDK, `error_result()` sets `is_error` on the `tool_result` block, and the Messages API doesn't allow `is_error` and `status` on the same block. The `status` field belongs to async tools, the feature that lets you answer a slow call at once and send the outcome later.

Any result that carries `status` should start from `call.result("...")` and add `.status(...)`. For a call that is still in progress:

```rust
call.result("...").status(ToolResultBlockParamStatus::Running)
```

If existing code routes results through `error_result()`, move the ones that need a `status` to this form.